A task `description`, a `rubric` for the grader and a `max_iterations` value go into one client-sent event to begin a graded goal in Claude Managed Agents (beta). The rubric can reference an uploaded file, as in `{"type": "file", "file_id": "file_01..."}`. The echo of that event includes fields the client did not send: `outcome_id`, spelled `outcomeId` in Java, `outcomeID` in PHP and `OutcomeID` in C# and Go, plus the timestamp `processed_at`, spelled `processedAt` in Java and PHP and `ProcessedAt` in C# and Go. The event's type is `user.define_outcome`.